**Edit, validate, fix, repeat: sample steps for an Agent Skill**

When edits must pass a check before the agent continues, an Agent Skill can number the steps. First the agent makes its edits. Next it runs a validation script:

```bash
python scripts/validate.py output/
```

If that fails, the agent reviews the error message, fixes the issues and runs validation once more. The fourth and final instruction reads "Only proceed when validation passes." Written this way, the editing workflow is a worked example of the validation loop pattern.